**Request-time membership in parent-level analytics**

Membership in a parent-level report from Claude's Usage and Cost Analytics API (beta) is fixed at the moment of the request, whatever date range is queried. Three rules apply to child organizations, which are the organizations linked under the parent. A current child is counted, including the usage it had before joining. A former child is dropped completely, even for dates when it was still linked. A child with HIPAA readiness enabled is also omitted, and the response doesn't mention it.